By default, running `/cd` in Claude Code to move the session into an unfamiliar directory brings up a prompt asking you to trust it, and that holds as long as no `Cd` rules exist. To confine `/cd` to approved locations instead, list them, for example with `Cd(~/code/**)`. From then on, `/cd` refuses any target whose resolved directory matches none of the listed patterns. This allowlist mode is triggered by adding any `Cd` allow rule.